A workspace rate limit of 1,500,000 input tokens per minute, inside a Claude API organization whose limit for the model is 2,000,000, leaves 500,000 for the other workspaces plus whatever the limited one doesn't use. At full use of 1,500,000, the others have 500,000. At 1,000,000, they have 1,000,000. At zero, the whole 2,000,000 is left for them.